Nine kinds of tool appear in the connector table of one plugin in Anthropic's knowledge-work-plugins repository: calendar, chat, cloud storage, CLM, CRM, email, e-signature, office suite and project tracker. In plugin files they are written as `~~calendar`, `~~chat`, `~~cloud storage`, `~~CLM`, `~~CRM`, `~~email`, `~~e-signature`, `~~office suite` and `~~project tracker`, placeholders standing for the product a user connects. The plugin with this set of categories is the Legal Productivity Plugin.